Ultracode, the Claude Code setting for automatic orchestration of dynamic workflows (scripts that run many subagents), counts as an opt-in to large runs. Three checks therefore don't apply while it is on:

* A workflow run doesn't show the `Large workflow` warning.
* The session's concurrent subagent limit isn't enforced for subagents that Claude spawns with the Agent tool.
* In auto permission mode, there is no prompt to approve the first workflow launch.

Ultracode is turned on with `/effort ultracode` and off with `/effort ultracode off`.